**`HEAD /api/hello` from Claude Code**

`HEAD /api/hello` is a connection-warming probe that Claude Code sends at startup to an LLM gateway using the Anthropic Messages format, the format selected with `ANTHROPIC_BASE_URL`. The gateway does not have to serve it and can reject the request. Claude Code skips the probe altogether in two configurations: when an HTTP proxy is configured, and when a client certificate is configured.